**Availability of workload authorization grants**

Workload authorization grants let an agent call an OAuth-protected MCP server as itself, with no secret to store. They are in beta on every model through Managed Agents on the Claude API, and organizations get access by request. Requests need the beta header:

```bash
-H "anthropic-beta: managed-agents-2026-04-01"
```

Using an identity provider to control which agents get access is in beta as well. For integration details, mention your provider when you request access.